**Q: Our team keeps its meeting records in Tana, and I've been wondering about hooking it up to Claude. My understanding is that Claude could then draw on more than the transcripts, like the decisions and follow-ups too. Have I got that right?**

Yes. Tana's listing in the Claude marketplace names four kinds of material that become context once you connect Tana to Claude: meeting transcripts, decisions, typed documents and action items. The listing describes them as "fuel for any Claude conversation," so their use is not tied to one special kind of chat. You could, for example, bring a past meeting's decisions and action items into a conversation where you are planning the next steps.